# How to offer Claude the text editor tool and answer its first `view` call (Python SDK)

These steps use the Claude Messages API, the `anthropic` Python SDK and `claude-opus-5-6`.

**1. Declare the tool.** The text editor tool lets Claude read and change files through your application. A type and a name are enough to define it.

```python
import anthropic

client = anthropic.Anthropic()
tools = [{"type": "text_editor_20250728", "name": "str_replace_based_edit_tool"}]
question = {
    "role": "user",
    "content": "There's a syntax error in my primes.py file. Can you help me fix it?",
}

response = client.messages.create(
    model="claude-opus-5-6", max_tokens=1024, tools=tools, messages=[question]
)
```

**2. Recognize the call.** A response that invokes the tool has `stop_reason` equal to `"tool_use"`. Its content holds a `tool_use` block with an `id`, the tool's `name` and an `input`. A text block may come ahead of it, so search by type instead of taking the first block.

**3. Read the file yourself.** For a `view` command, your code opens the `path` and collects the contents.

**4. Send the result back.** Make a new request with the same `tools`, the original user message, the assistant turn with its `tool_use` block, and a `user` message carrying a `tool_result`.

```python
response = client.messages.create(
    model="claude-opus-5-6",
    max_tokens=1024,
    tools=tools,
    messages=[
        question,
        {"role": "assistant", "content": [{
            "type": "tool_use",
            "id": "toolu_01AbCdEfGhIjKlMnOpQrStU",
            "name": "str_replace_based_edit_tool",
            "input": {"command": "view", "path": "primes.py"},
        }]},
        {"role": "user", "content": [{
            "type": "tool_result",
            "tool_use_id": "toolu_01AbCdEfGhIjKlMnOpQrStU",
            "content": "1: def is_prime(n):\n2: ...",
        }]},
    ],
)
```

The file content is shortened here. The `tool_use_id` repeats the `id` of the call being answered. The `1:` and `2:` prefixes are optional, but they are essential if `view_range` (reading part of a file) and `insert_line` (adding text at a position) are to work well.